Uncertain prior authorization cases are meant to reach a person's attention. When confidence in an assessment is low, the result should be a warning or human review, and borderline cases should be flagged for a human reviewer. This depends on Claude reporting its confidence ratings truthfully. Anthropic's Prior Authorization Review skill, in the anthropics/healthcare GitHub repository, states the expectation as "honest confidence" in Subskill 1, Intake & Assessment.